# Troubleshooting the Compliance API's effective organization settings call

These entries concern the request that retrieves the settings currently enforced for an organization:

```bash
curl https://api.anthropic.com/v1/compliance/organizations/$ORGANIZATION_ID/settings \
    -H 'anthropic-version: 2026-10-21' \
    -H "Authorization: Bearer $ANTHROPIC_COMPLIANCE_API_KEY"
```

### The request returns 404

Either the organization is unknown, or it sits outside the organization hierarchy of the API key you used. Verify that `ORGANIZATION_ID` holds the organization's UUID, then verify that the key's hierarchy contains that organization.

### Looking up a setting as a property of `settings` fails

A path like `settings.access_transparency_enabled` does not exist, because `settings` is an array. Its elements look like `{"name": "access_transparency_enabled", "value": true, "type": "boolean"}`. Search the array for the element with the matching `name`, then read its `value`.

### You cannot find Access Transparency

Look for the exact name `access_transparency_enabled`. It is a boolean setting and is always included, so a failed lookup points to a mistake in the name or the search.

### A different setting is absent

Settings that the organization's administrators cannot change, such as ones controlled by Anthropic policy or unavailable to the organization, are omitted unless they report a compliance arrangement with Anthropic. Some settings, including `verified_domains` and `identity_providers`, are returned only to keys that are not restricted to a single organization.

### Fields in `api_keys` fail to parse

Check the types your parser expects for the listed Compliance API keys. Both `created_at` and `expires_at` are date-time strings, for example `"2019-12-27T18:11:19.117Z"`, not numbers. The `is_active` field is a boolean, not a string.